**So I want my plugin to look something up, make it if it's missing, and then tag it with extra info. Can a Claude Code command string MCP calls together like that?**

Yes, and the plugin-dev toolkit's tool-usage reference for MCP (Model Context Protocol) tools names this the sequential tools pattern, which chains multiple tool calls. Its example is close to what you describe:

```markdown
Steps:
1. Search for existing items: mcp__plugin_api_server__search
2. If not found, create new: mcp__plugin_api_server__create
3. Add metadata: mcp__plugin_api_server__update_metadata
4. Return final item ID
```

Three different tools are involved. The create call is conditional and runs only when the search finds nothing. Metadata is added next, and the chain ends by returning the ID of the final item.